Claude Academy's course "Building effective human-agent teams" includes a lesson titled "Why multiplayer AI matters." The lesson sets two learning goals. First, learners should be able to explain how work changes when a team moves from single-player AI, where each person uses AI alone, to multiplayer AI, where humans and agents share a workspace. Second, they should be able to identify the specific team norms that help multiplayer agents support a team effectively. The lesson illustrates this with a fictional group, the Lantern team, preparing to launch a health tracker app.